**A mystery file called `nul` on Windows**

*Q: There's a file named `nul` in my folder on Windows and I never created it. I use Claude Code with a custom status line and a couple of hooks. Could they be related?*

A: They could. A hook or a status line can leave behind a stray file named `nul`. Claude Code 2.1.359 (January 5, 2027) added, on Windows, a `claude doctor` warning that explains such a file when it was left by a hook or status line. Run the check and read the warning:

```bash
claude doctor
```

This warning is specific to Windows. If you don't see it, confirm with `claude --version` that your installation isn't older than 2.1.359.